**I always sleep for exactly the `retry-after` value and retry, because that's when the window resets. Any Compliance API cases where that logic breaks?**

There are two. These Compliance API budgets send a 429 whose `retry-after` header is `1`:

* The second request budget on the remote session endpoints (sessions that run in the cloud), which sits on top of the shared limit.
* The delete budget for project and file deletes in the new projects experience.

For both, `1` is a minimum wait and not a promise that capacity has returned. A client that sleeps one second and retries in a tight loop can keep collecting 429s. Wait at least that second, and if the 429 repeats, back off exponentially so that each wait is longer than the last.